Answering the "Claude in Chrome extension detected" dialog in Claude Code saves a setting, and so does turning Chrome on by default from `/chrome`. To find the option afterward, open `/config` and look for **Claude in Chrome enabled by default**. All three lead to one global config key in `~/.claude.json`, named `claudeInChromeDefaultEnabled`, which decides if Chrome integration is on when an interactive CLI session begins.